A sales development rep named Hannah has a habit she dislikes: copying an email thread, pasting it into a chat with Claude, copying the reply, and pasting that into her CRM. Details get dropped along the way.

What she needs is a connector. In Claude, a connector gives Claude access to a tool her team already uses, such as her calendar, email, or CRM. Once connectors are added, Claude can search those apps and take actions in them for her, so she no longer moves details from one app to another by hand. She can ask Claude to find the thread itself. Claude works through her own account in each tool, so it has the same access she does, and depending on her permission setting it asks for approval before an action such as saving a draft or changing a record.